A freelance developer named Oluwaseun finishes a recipe-planning add-on for Claude late on a Friday. He is ready to send it in for listing, and he is curious about what happens first. Does it sit untouched until someone gets around to it, or is it checked right away?

With the Claude directory submission portal, which developers on paid Claude plans use to submit plugins, the checks begin at the moment of sending. Each submission is validated and safety-scanned as soon as the developer sends it. Both steps apply to every submission, so Oluwaseun's plugin goes through them whether he points the portal at a remote MCP server or submits a GitHub repo that bundles MCP servers and skills. He can then follow the plugin's review status in the portal.